The product lead of a meeting-notes app is drafting a launch plan. Enterprise customers keep asking whether the app's Claude API usage can go on their own Claude organization's bill, and she wants to know how stable the mechanism is before she promises a date.

The mechanism is Claude Platform OAuth, and it is a Beta Service. That means prerelease software, provided under her company's agreement with Anthropic (for example, the Commercial Terms of Service) and under the Service Specific Terms. Her plan should carry two warnings. First, its endpoints, parameters, and behavior can change during the beta, so code that works today may need edits later. Second, it might not be suitable for production use. She schedules a pilot with two customers and reserves engineering time for changes.